**Two approvals in one connector sign-up**

A person signing up with Claude while adding a connector can say yes to two different things. Agreeing to the developer's question about their identity happens on Claude's side, on Claude's approval page. Letting an OAuth client, Claude for example, into their account with the developer happens on a page the developer supplies. Having that second page is a prerequisite of the beta flow, and it is called the permission screen.